Anthropic's record of Safety Correspondence exists in addition to whatever is delivered to you under Enterprise Frontier Safeguards (in beta). Safety Correspondence means Safety Cases, Safety Notices, and your Safety Case Responses. Anthropic keeps this record wherever your Safety Cases are delivered, and authorized Anthropic personnel can read it. The record doesn't contain prompts or responses.